A project lead pastes her designs and known proteins into one spreadsheet and notices that the known proteins look a little greasier on the surface. The Binder Gauntlet back-tests (`binder-gauntlet/backtests.md` in anthropics/life-sciences) warn that the structures are not like for like.

The reference structure columns come from experimental structures, which lack disordered loops and termini. A median 6% of each sequence is unresolved, so these structures read slightly more hydrophobic than complete models. A design's values come from a predicted complex. Coverage is also partial: 18 of the 24 references have a structure and 15 have a partner chain, and antibody Fab chains were cut to the Fv, the variable region.

The page's instruction is to say which is which whenever the two sit in one table, so she should label each row as experimental or predicted.